**Which tracing value wins in the Anthropic Java SDK: environment or system property?**

Two outside sources can disagree about an OpenTelemetry setting for an Anthropic Java SDK client. An environment variable may say one thing while a Java system property says another. The system property is the one that applies. If a client built with `fromEnv()` seems to ignore a tracing environment variable, check whether the process sets any of these three properties: `anthropic.openTelemetry`, `anthropic.openTelemetryTracesContentMode` or `anthropic.openTelemetryTracesMaxContentBytes`.